Building citation in-house proved really hard to do and to maintain for the team behind CoCounsel, the Thomson Reuters AI platform powered by Claude. Anthropic's Citations feature made citing and linking to primary sources much easier to build, maintain and deploy, and it "not only helps minimize hallucination risk but also strengthens trust in AI-generated content." This account, published in Anthropic's June 23, 2025 announcement, comes from Jake Heller, CoCounsel's Head of Product.